Before any handoff memo can be written, a law school clinic must know which cases are active and who takes over each one. Active cases are gathered from intake records, `deadlines.yaml` case_ids and client-comms folders, and every outgoing student owner is matched to an incoming one or marked "TBD — professor to assign". Where no central list of active cases exists, Claude is told to request one instead of guessing. This is Step 1 of `/semester-handoff`, a skill in the legal-clinic plugin in anthropics/claude-for-legal.